Claude API restrictions for `limited` networking sandboxes in Claude Managed Agents (beta) make the API reject some calls from the cloud sandbox. Example situations where they matter:

- Sandbox code uses a key or token from another Claude organization.
- Sandbox code creates or updates agents, sessions, environments, or deployments.
- Sandbox code makes API calls that save vault credentials or change memory stores.
- Sandbox code redeems a fallback credit.
- A self-hosted worker runs inside the sandbox.

These are examples, not the full list of rejected calls.